The alphaXiv listing in the Claude marketplace, which offers search and full-text access over arXiv pre-prints, names six tools. In the order shown on the page, they are:

- `answer_pdf_queries`
- `get_paper_content`
- `read_files_from_github`
- `embedding_similarity_search`
- `full_text_papers_search`
- `agentic_paper_retrieval`

These six names appear together under the heading "Tools" on the alphaXiv page.